Objects are still trickling into the old Amazon S3 bucket of a sports-commentary generator after its workspace was moved to a new one. A teammate proposes removing the old bucket's IAM roles to make it stop.

Leave the roles and the bucket in place. With customer-owned storage under Enterprise Frontier Safeguards (EFS, in beta), moving a workspace to a different bucket, or off EFS altogether, doesn't take effect right away. After a move between two Amazon S3 buckets made in one Claude Console save or one Admin API request, new Sealed Safety Data can still go to the old bucket for a while. Such a move doesn't by itself send new data to Anthropic-managed storage.

Keep the old bucket and Anthropic's access to it. In the Admin API, send the attach request with the new bucket's ID without detaching the old bucket first, because detaching first can send new Sealed Safety Data to Anthropic-managed storage.